Projects are self-contained Claude workspaces with their own chat histories and knowledge bases, available on all paid Claude plans according to Anthropic's "Skills explained" guide of March 5, 2026. Each project includes a 200K context window in which users can upload documents, provide context and set custom instructions that apply to all conversations within that project. The guide adds a caveat: in Claude Code, projects now work differently.